**My understanding is that a session-level model override in Claude Managed Agents gets merged with the agent's model settings, so `effort` survives. Correct?**

Not for `effort`. When a session in Claude Managed Agents (beta) overrides `model` through `agent_with_overrides`, the effort level saved on the agent isn't carried over. An override that omits `effort` runs at the default effort level of the model it names, whatever the agent had configured.

To keep a particular level, write it into the override, where it sets the effort level for the session. In Python:

```python
agent = {
    "type": "agent_with_overrides",
    "id": "agent_abc123",
    "model": {"id": "claude-opus-5-6", "effort": "xhigh"},
}
```

Drop the `effort` key from that `model` object and the session falls back to the default effort level of Claude Opus 5.6.